Gideon wrote an approval handler that says yes to certain actions and, in the same reply, switches the session to another permission mode. In his Cowork cloud sessions the actions still get approved, yet the mode never switches.

This is intended behavior as of Claude Code 2.1.300. The release changed `PermissionRequest` hooks, the handlers that answer permission requests, in Cowork cloud sessions. When a hook's allow includes a `setMode` update, that update is now ignored. The rest of the approval still applies, so the action Gideon's hook allowed goes ahead as usual.

The changelog states this change for Cowork cloud sessions specifically. In those sessions Gideon can keep using the hook to approve actions, but he cannot count on its `setMode` update to change the mode.